Adaptive thinking is switched on in a Claude API request by giving the `thinking` setting the type `"adaptive"`:

```
thinking: {type: "adaptive"}
```

Anthropic recommended this configuration for Claude Opus 4.6 when the model launched on February 5, 2026. The same launch deprecated the alternative for that model, manual thinking, which uses `type: "enabled"` together with `budget_tokens`.